A developer building a code-migration assistant wants the agent to read a framework's online manual, while the shell commands it runs stay cut off from as much of the internet as possible. She plans to add the manual's host to the network allow-list and assumes only the page-reading tool gains access.

That assumption does not hold in Claude Managed Agents. Under `limited` networking, the environment's `allowed_hosts` list governs both the session's sandbox (the container where tools such as `bash` run) and the `web_search` and `web_fetch` tools. A host added to `allowed_hosts` so that a web tool can reach it is also opened to the sandbox. Once she lists the manual's host, commands run in the container can contact it too. She should weigh each addition as a grant to both, and list only hosts she is content for the sandbox to reach.